A market-research agent appends every Claude response to its history without looking at it. While a long survey analysis runs, one response comes back empty, and another stops in the middle of a tool call.

The agent relies on async tools on the Claude Messages API, which let the application answer slow calls as running and send results later. Neither response belongs in `messages`. An empty response is left out. When `stop_reason` is neither `tool_use` nor `end_turn`, the loop stops and leaves the response out as well. One such case is `max_tokens`, which can cut a tool call short. In Python:

```python
if response.stop_reason not in ("tool_use", "end_turn"):
    print(f"Claude stopped early: {response.stop_reason}")
    return

def add_response(content):
    if content:
        messages.append({"role": "assistant", "content": content})
```

The first check runs inside the loop function before anything from the response is stored.